A sports newsroom's match-recap writer runs on Claude Platform, and its developer has a Premium Azure vault ready. His draft runbook makes the company's key in three loose steps: generate it, restrict what it may do, then label it for Anthropic.

For customer-managed encryption keys (CMEK) with Azure Key Vault, one command does all three. It creates a 256-bit AES key, limits it to wrapping and unwrapping, and adds the organization tag:

```bash
az keyvault key create \
  --vault-name <your-vault-name> \
  --name <your-key-name> \
  --kty oct-HSM --size 256 \
  --ops wrapKey unwrapKey \
  --tags anthropic-org-<ORGANIZATION_UUID>=true
```

`<your-vault-name>` is the vault's name. `<ORGANIZATION_UUID>` is the Anthropic organization ID in lowercase, without the `org_` prefix. `<your-key-name>` must be a name that no other key in the vault uses, because reusing one adds a new version to the existing key instead of creating a separate key.